A tabletop game publisher's developer is about to stand up a small web server whose only purpose is delivering style guides and helper programs to an agent on `claude-opus-4-8`. Before provisioning it, she asks where such material would live if the platform handled it.

With Agent Skills it lives on disk beside the agent. Each Skill exists as a directory on a virtual machine, inside a code execution environment where Claude has filesystem access, bash commands and code execution. In the Skills architecture, the agent virtual machine offers Bash, Python and Node.js, and its file system holds directories such as:

```text
skills/bigquery/
skills/docx/
skills/nda-review/
skills/pdf/
```

Claude moves through them with the same bash commands a person uses on their own computer. On the Messages API, the environment is the code execution tool's container, so the request includes that tool and lists each Skill's `type` and `skill_id` in `container.skills`.